A seed catalog publisher uses the Claude API to locate each packet in contact-sheet photos. Now and then a photographer delivers a huge file, the request succeeds, and the returned boxes miss the packets. The developer would prefer a loud failure to bad boxes.

The misses happen because Claude downscales an image that exceeds the model's limits and reports pixel coordinates for the smaller version, without any warning. One setting on the image block changes that behavior:

```json
"transformations": {"oversized_image": "error"}
```

With this field set, an image that would have been resized gets a 400 error, and the error names the size that fits. The publisher's pipeline can catch the 400, resize the photo to that size and send it again. The coordinates then apply directly to the resized photo.